**Region lookup order for Python's `AnthropicBedrock`**

`AnthropicBedrock`, the Python SDK client for Claude on Amazon Bedrock's `bedrock-runtime` endpoint, resolves its AWS region in a fixed order. An explicit `aws_region` argument decides the matter. Failing that, the SDK reads `AWS_REGION` / `AWS_DEFAULT_REGION`. Next comes the region configured for your boto3 session or AWS profile, including `~/.aws/config`. If none of these yields a region, the result is a `ValueError`.

```python
from anthropic import AnthropicBedrock

client = AnthropicBedrock()  # region comes from the environment or AWS profile
```